The usage export is in Downloads, the success plan is on the desktop, and the survey results are attached to an old email. Mei, a technical account manager, wants one place for the inputs to a customer health review and one place to find the result.

A working folder in Claude Cowork gives her both. She drags the files into a single folder on her machine, then points Cowork at it. For an account called Northwind, the folder might look like this:

```
Accounts / Northwind / health
  usage-export-apr.csv
  success-plan.docx
  nps-responses-q1.csv
```

Cowork reads the usage export, the success plan and the latest NPS (Net Promoter Score) responses from that folder. When the account health summary is done, Cowork writes it back to the same folder, next to the files it was based on.